The head of legal operations at a manufacturer is planning next year's tooling and asks how Claude would gather amended contracts from company systems instead of uploads.

The amendment-history skill in the commercial-legal plugin of Anthropic's claude-for-legal repository describes two integrations, both marked "coming soon". For the CLM integration, if connected, it describes searching by counterparty name or agreement title, pulling the base agreement and all amendments, and ordering them by the execution dates that record metadata typically includes. For the document repository integration, if connected, the search is by counterparty name or filename. It looks for patterns like "Amendment", "Addendum", "Amendment No. 1", "First Amendment" or numbered suffixes, pulls all matches, and sorts by file date or filename numbering. Direct upload carries no "coming soon" label.